# Refactoring a tool handler so that it trusts IDs only (TypeScript)

An agent on `claude-opus-5-6` uses async tools on the Claude Messages API. Its fraud check is answered with `status: "running"`, and Claude goes on calling tools in the meantime. It can therefore call `issue_refund` before the check has passed.

The first version believes whatever the call contains. `db` and `payments` are the application's own modules:

```typescript
async function issueRefund(input: { payee: string; approved: boolean }) {
  if (input.approved) await payments.send(input.payee);
}
```

Both fields come from Claude. `approved` is Claude's claim, not the fraud system's verdict, and `payee` is used directly from the call.

The second version narrows the input to the refund's ID:

```typescript
async function issueRefund(input: { refundId: string }) {
  const approval = await db.findApproval(input.refundId);
  if (!approval) {
    return { status: "failed", text: "No approval on record for this refund." };
  }
  const refund = await db.findRefund(input.refundId);
  await payments.send(refund.payee);
  return { text: "Refund issued." };
}
```

The agent loop puts the returned status and text into the call's `tool_result` block. A block can't carry both `status` and `is_error`, so the refusal sets only `status`.

Three properties make this version safer:

1. **The call is refused until a pass is on record.** An early call produces `status: "failed"`.
2. **The record has a trusted author.** The approver or the fraud system writes the row that `findApproval` reads. Nothing that Claude sends, and no text that a tool passes on, creates it.
3. **The payee comes from storage.** The same rule covers an address or a URL. When a tool does have to accept such a value, check it against a list that your application keeps.